The Cobrowse 5-Minute Preflight Runbook is the file `RUNBOOK.md` in the `cobrowse-sdk` skill of the Zoom plugin, a partner-built Claude plugin kept in the anthropics/knowledge-work-plugins GitHub repository. Its full path is `partner-built/zoom-plugin/skills/cobrowse-sdk/RUNBOOK.md`. The runbook is meant to be used before deep debugging, and its stated job is to catch the most common Zoom Cobrowse failures quickly.